The Anthropic workshop "How to ship and scale agents with Claude Managed Agents" covers its build in six functions. Within those six functions, participants define an Agent, an Environment and a Session, stream events, and wire up custom tools for an incident-investigator agent. According to Anthropic, participants leave with three things: a running agent, the mental model for the server-side loop, and a roadmap to production features.